**Consumer and merchant agents compared in the Claude commerce blueprint**

Anthropic's open blueprint for commerce agents on Claude defines two agents. They share one architecture, one set of tools, and one setup, along with a presentation layer that serves both customer-facing and internal use. What a team varies is the set of skills, chosen by need and tuned to its industry.

| | Consumer agent | Merchant agent |
|---|---|---|
| Audience | Customers | Merchants (internal) |
| Purpose | A conversational layer embedded in the company's app that helps customers move from intent to cart | Runs store operations so that merchants can question performance |
| Skills | Catalog search and discovery; planning and shopping lists; cart actions and checkout; customer care; personalization and memory | Sales analytics and insights; catalog and inventory management; promotions; campaign management; personalization and memory |

Each agent has five listed skills, and personalization and memory is the only one that appears in both lists.

Anthropic makes a different business case for each. On its Claude for commerce page, it says that the consumer agent helps shoppers find, compare, and decide inside the company's app. Those shoppers then check out without going to a marketplace or a third-party assistant, so the company keeps its customer relationships.

For the merchant side, Anthropic's claim concerns staffing: one merchant agent covers ground that used to take a few operators. The examples it gives are catching price drift, keeping the catalog current, and drafting promotions.